Yusuf administers his company's Claude for Enterprise account. He has gone through every admin settings screen looking for a switch that stops Anthropic from storing Claude Code prompts and responses, and he can't find one.

What he wants is Zero Data Retention (ZDR) for Claude Code, and it cannot be enabled from admin settings. It is not part of the standard Claude for Enterprise plan and is available only to qualified accounts. To request it, Yusuf contacts Anthropic sales or his Anthropic account team. The account team submits the request internally, and Anthropic reviews it and enables ZDR on the organization after confirming eligibility. All enablement actions are audit-logged. ZDR is enabled per organization, so any new organization under the same account needs it enabled separately through the account team.